**Ending remembered MCP approvals over SSH: all tools or only some**

To stop Claude Desktop on 3P from storing or honoring **Always allow** approvals for every managed MCP tool in Code sessions on SSH hosts, an administrator sets `mcpPersistentAlwaysAllowEnabled` to `false`. To do the same while leaving alone the tools a server marks as read-only, the administrator sets `mcpWriteToolsAlwaysAllowEnabled` to `false` instead. That read-only exemption exists only from Claude Desktop 20.12914.0; before that version, turning off either key has the app drop and ignore these approvals.